**Enforcing an allowed range of Claude Code versions**

Limiting an organization to a window of Claude Code versions takes two managed settings, one for each end. The lower end, here 2.1.285, is set in `managed-settings.json` like this:

```json
{
  "requiredMinimumVersion": "2.1.285"
}
```

Versions older than 2.1.285 then fail to start. Adding `requiredMaximumVersion` beside `requiredMinimumVersion` supplies the upper end and completes the range. Claude Code v2.1.163 or later is needed for either key.